An engineering lead at a translation agency is reviewing a pull request that measures every document's size through the Claude API before the document is sent for translation. His worry is that an extra call in front of each request will double the bill, or eat into the rate limit, the cap on how much the app can send, during busy mornings.

Neither happens. Token counting, the `client.messages.count_tokens()` call in the Python SDK that returns a request's number of input tokens, is free. It also has its own rate limit, separate from the one for sending messages, so counting a document doesn't use up the agency's limit for `client.messages.create()` calls. Counting does still have a limit of its own. He can approve a design in which each document is counted first, with the model that will translate it, and sent only when it is under the agency's chosen size.